Halfway through a large cake order, a bakery's ordering assistant lost the flavours, tiers and pickup date. The backend had asked Claude to condense the chat, seen HTTP 200, and overwritten the history with what came back, which was an empty list.

The status code doesn't confirm a summary. In on-demand compaction (beta on the Claude API, header `compact-2026-09-04`), a summary is produced only when the summarization call ends normally with text and no tool call. Otherwise the response is still a 200, with empty `content`. Code should read `stop_reason` before looking for the `compaction` block, as in this Python check, where `summary` is the compaction response:

```python
if summary.stop_reason == "compaction":
    history = [{"role": "assistant", "content": summary.content}]
```

Any other value leaves `history` untouched. In every no-summary case the conversation can continue as it is, and the bakery's code can try compacting again later.